A grain-elevator inventory system's operator has a drawer of existing certificates from her in-house authority and hopes to reuse a pair for linking an MCP server to Claude Platform. One carries a SHA-1 signature, one expired last month, and one uses ECDSA P-384 with SHA-384.

For MCP tunnels on Claude Platform (research preview), the same baseline applies to the CA certificate registered on the tunnel and to the server certificate that the tunnel proxy presents. Each must be within its validity period. Its key must be RSA 2048-bit or larger, or ECDSA P-256 or larger. Its signature must be SHA-256 or stronger.

So the SHA-1 certificate and the expired one are out. The P-384 certificate passes these checks, though it still has to meet the extension rules for its role. These rules concern only certificates from her own PKI; the tunnel's setup component generates compliant ones automatically.